`CLAUDE_CODE_DISABLE_ALTERNATE_SCREEN` and `CLAUDE_CODE_NO_FLICKER` are the environment variables Claude Code checks first when choosing a starting renderer, and the first matching rule wins. `CLAUDE_CODE_DISABLE_ALTERNATE_SCREEN=1` or `CLAUDE_CODE_NO_FLICKER=0` starts the classic renderer. Next, `CLAUDE_CODE_NO_FLICKER=1` starts fullscreen rendering, a research preview. Both rules outrank a saved `tui` setting. This ordering doesn't apply to attached background sessions, which render fullscreen, or to other sessions in screen reader mode, which use the classic renderer.